Nkechi's platform team publishes one hostname for five development machines, and DNS rotates among them. She is about to let Windows users point Claude Desktop at that name and wants to know whether the rotation is safe.

It needs a change first. In a Claude Desktop SSH remote session that uses the OpenSSH client, a Windows device doesn't make a single sign-in. It signs in at least twice each time it connects or reconnects, and once more for each terminal, and a Windows host needs at least one more sign-in each time.

For that reason, load balancers and round-robin DNS must send all connections from one device to the same machine. Nkechi configures the pool so that each laptop always lands on one server.